An organization that stores data outside the US and also isn't enabled to run Claude's sessions in the cloud gets `503`, not `403` `remote_sessions_not_enabled`, when it adds to a Bundle with the Claude Tag API, a beta for Claude Enterprise organizations only. Non-US storage ranks fourth and cloud sessions fifth. Ahead of them come a restricted compliance configuration such as zero data retention, then use of a customer-managed encryption key (CMEK), then CMEK approved or not ruled out. The earliest restriction that fits determines the response.